**Worked example: a two-line RFQ with gaps, under the claude-for-manufacturing intake form contract**

Suppose the `customer-inquiry-intake` skill of the claude-for-manufacturing plugin processes a hypothetical request for quote (RFQ) with two parts. Line 1 gives one finish in the email and another on the drawing. Line 2 names no material.

The problems go to different registers. Line 1's conflict belongs in `ambiguous_register`, with `line_no`, `field`, `why_it_matters` and `values_found` listing both finishes, each with its `source_ref`. Line 2's gap was never stated, so it belongs in `missing_register`:

```yaml
missing_register:
  - line_no: 2
    field: material
    why_it_matters: quote-build blocks a line with no material
    should_have_come_from: the drawing or the RFQ text
```

The constraint check did not end the sequence before questions were drafted, so the required `hard_disqualifier_stopped` is false. It would be true if the check had stopped things there.

Assume line 1's `line_recommendation` is `bid` and line 2's is `no_bid`. The inquiry-level `recommendation` rolls these up to `partial`, a value added in contract version 7 beside `bid` and `no_bid`. It remains advice, never a decision. Setting it makes `recommendation_reasoning` and `constraint_violations` required, and each violation states the constraint, requested value, plant capability, source and `is_hard_disqualifier`.

With the material question open, the recommendation is issued anyway and `recommendation_provisional` is true. `would_change_recommendation` must then name the question, the affected line (2 here, `all` in other cases) and what that line's recommendation becomes under which answer.

If the customer stays silent long enough for the inquiry to go stale, `inquiry_state` moves from `open` to `stale` and `stale_since` is required. Its only other value is `superseded`; the skill never sets `closed` or `declined`. A reply is logged in `answers_received` with date and `source_ref` and revises this same inquiry.